Claude Opus 4.6 and Claude Sonnet 4.6 support extended thinking on the Claude API's Messages API, but with deprecated status. Extended thinking is the setting where a request sends `thinking.type: "enabled"` and a token budget in `budget_tokens`. The recommended alternative is adaptive thinking. To migrate a request, remove the budget, set the thinking type to `"adaptive"`, and pick an effort level.